Agent identity on Docker Compose adds two tasks to every upgrade of self-hosted Claude Managed Agents. First, copy the `agent-identity` directory into the new Compose directory with `cp -a`, putting `sudo` in front when root owns the directory. It contains the key that signs agent tokens. Second, make the same `volumes:` edit in the new `docker-compose.yml` that you made for the previous release.